If a running script can't be allowed to continue, asking the agent to end it is not enough. A `user.message` with that request targets only part of the primary thread's work, and the agent might not act on it. Claude Managed Agents sessions with async tools (beta) have an event for this case. It ends all open scripts of the threads it reaches, not just one, and it closes their open calls. That event is `user.interrupt`.